Adapting an OpenTelemetry registration script from one Claude platform to another leaves the payload untouched: `endpoint_url`, `workspaces`, and the `anthropic-version: 2026-10-21` header carry over. Three things change. The URL moves to the platform's address. Credentials switch between a Bearer API key on the Claude API, SigV4 signing on Claude Platform on AWS, and a `gcloud` access token on Google Cloud (Anthropic managed). On AWS, the example adds an `anthropic-workspace-id` header. The operation in each case is Create a Telemetry Destination.